A platform engineer is building a container image with Claude Code preinstalled for her team. The build reaches the install line and sits there without finishing, and she has been cancelling and restarting it by hand. One fix for a Claude Code install that hangs in Docker is to set a working directory in the Dockerfile before the installer runs:

```dockerfile
WORKDIR /tmp
RUN curl -fsSL https://claude.ai/install.sh | bash
```

Order matters here: the `WORKDIR /tmp` line comes first, and the `RUN` line with the install script follows it. She rebuilds the image after the edit. If she builds with Docker Desktop, a second fix is available as well, which is raising the memory limit under **Settings > Resources** and rerunning the build.